**`bid_decision_basis` and lapsed confirmations**

`bid_decision_basis` records the recommendation an estimator ruled on, under the intake form contract of Anthropic's claude-for-manufacturing plugin. A confirmation covers only that recorded recommendation. If answers arrive later and re-scoring changes it, for the inquiry or for any line, `bid_decision_state` and the changed line's `line_bid_decision` return to `draft`. `bid_decision_reset` then says what changed, and Gate 2 of Chain 1 (RFQ to quote) is asked again, naming the change. A decline is not reset in this way, and reopening one is a new decision.